A developer reconciling costs finds 535 input tokens and 0 output tokens reported for a model that declined a Claude API request. Was that attempt charged? The counts alone can't say, since server-side fallback (the beta feature that reruns refusals on another model) reports a declined attempt's tokens in `usage.iterations` regardless of billing. A decline before any output is billed only in the billed categories, so the developer checks the category at `trigger.category`, on the `fallback` block that comes after the attempt.